To see today's and this week's scheduled work, how scores are trending, the subjects that are slipping and when each subject next comes up, a student using Anthropic's claude-for-legal Law Student plugin runs `/law-student:study-plan --status`. A student who wants the plan compressed into cram mode needs a different flag. Cram mode prioritizes high-yield material on an 80/20 basis, schedules MBE volume every day and tapers over the final 2-3 days, and the `study-plan` skill is forced into it with `--cram`.